# Briefing: performance-critical video in a Linux Zoom Video SDK app

**Subject.** Advice from the Zoom plugin's Linux Video SDK guide (knowledge-work-plugins repository, Anthropic) for teams whose raw video path must be fast.

**Which stack the guide recommends.** SDL2 or OpenGL is the recommendation for performance-critical apps. The other two recommendations serve different needs: libyuv, a library for YUV conversion, for simple apps, and Qt plus libyuv for cross-platform apps.

**What the OpenGL route involves.** The sample class `OpenGLVideoRenderer` derives from `IZoomVideoSDKRawDataPipeDelegate` and receives each YUV420 frame in `onRawDataFrameReceived`. It keeps three textures, `yTexture_`, `uTexture_` and `vTexture_`, one per plane, and fills each through `glTexImage2D` in `GL_LUMINANCE` format. The Y texture is `width` by `height`; the U and V textures are `width/2` by `height/2`. The V upload looks like this:

```cpp
glBindTexture(GL_TEXTURE_2D, vTexture_);
glTexImage2D(GL_TEXTURE_2D, 0, GL_LUMINANCE, 
            width/2, height/2, 0, GL_LUMINANCE, GL_UNSIGNED_BYTE, 
            data->GetVBuffer());
```

Colour conversion from YUV to RGB then runs in a shader on the GPU, invoked in the sample as `RenderWithYUVShader()`.

**How to process frames in the background.** A `YUVRawDataI420` frame that will be handled asynchronously is protected by reference counting, in a fixed order:

1. Check `data->CanAddRef()`.
2. If it returns true, call `data->AddRef()`.
3. Hand the frame to background processing, as in `processing_queue_.push(data)`.
4. Call `data->Release()` later, after the processing is done.

The `AddRef()` call and the queueing both sit inside the `CanAddRef()` check in the guide's example.